Noor, a technical writer, wants a running list of every file that changes while Claude Code works in her docs repository. She has been naming tools one by one in her automation and keeps missing some.

A `PostToolUse` hook runs immediately after a tool completes successfully, and it doesn't have to filter by tool name. If Noor omits the `matcher` or sets it to `"*"`, the hook runs after any tool completes successfully, apart from `EndConversation` calls, which skip this event. The hook can then find what changed by itself, for example with:

```bash
git status --porcelain
```

That setup doesn't cover tool calls that fail. To check the repository after those as well, Noor adds the same hook under the `PostToolUseFailure` event, so one script serves both outcomes.